What problem does this plugin solve? Who will use it and when? What should it do? Are there similar plugins to reference? Claude is told to put these four questions to a user whose description of a planned Claude Code plugin leaves the purpose unclear. A clear description is handled differently: Claude summarizes it and names the plugin type (integration, workflow, analysis, toolkit, etc.). Both paths end with the user confirming Claude's understanding, yielding a statement of purpose and target users. This is Discovery, Phase 1 of plugin-dev's `/plugin-dev:create-plugin` command.